**Briefing: Anthropic's webinar for nonprofit Claude admins**

*What it is.* "Claude for Nonprofits: An Admin's Guide to Data Handling and AI Policy" is an Anthropic webinar available on demand. Its intended viewer is the admin in charge of a nonprofit's Claude settings. The featured speaker is Maria Wang-Faulkner, Partner Success Manager, Beneficial Deployments at Anthropic.

*Its goals.* The session aims to help the admin do three things: answer the question "how does Claude handle our data?" in writing, put a one-page AI use policy in place, and invite staff with confidence.

*The problem it addresses.* Anthropic's description says that many teams hold off inviting staff until someone has written down two things, namely how Claude handles their data and what staff may use it for. The webinar takes on both.

*Its format.* The session is a live walkthrough of a Claude Academy tutorial with a similar name, "Claude for Nonprofits: Data handling and your AI use policy". At every step, the webinar states whether that step applies to Team, to Enterprise or to both.

*The data answers.* On the first of the two written items, the webinar supplies answers in writing about how Claude handles a nonprofit's data on Team and on Enterprise. These answers come with links to public pages, which the organization's ED (executive director), board or counsel can check.